`presentation_prompts.md`, a reference file of the math-olympiad skill in Anthropic's claude-plugins-official repository, opens with a comparison: "Aletheia's PDFs are beautiful; raw IMO output is not." Aletheia's PDFs serve as its model of polished mathematical writing. The file adds that the Erdős paper criticizes even Aletheia's own output: "somewhat overkill; any f whose inverse is at most [X] would suffice, no need to take the double exponential." Removing this kind of excess is a job of the skill's presentation pass, the rewrite that follows verification of a proof.